**Design note: selecting the advisor prompt per request in a mixed assistant**

Our assistant fixes code and also answers questions by browsing. Its executor, the model that carries out each task, is Claude Haiku 4.5. It can consult a stronger advisor model through the Messages API advisor tool, which is in beta (header `advisor-tool-2026-03-01`).

**Problem.** Under the default guidance Claude Haiku 4.5 is sparing with advisor calls. That suits our lookup traffic, where a low call rate is appropriate. It costs quality on coding traffic, where an early consult is reliably worth the expense.

**Rejected option.** We considered using Anthropic's alternative Haiku system prompt block, written for coding-heavy workloads, on every request. A close variant of it scored roughly 4 percentage points lower in accuracy than the built-in default on Anthropic's internal browse-comprehension benchmark of 1,266 items, and retrieval is a large part of our load.

**Choice.** For workloads blending coding with substantial retrieval, Anthropic's guidance is to stay on the standard suggested timing and advice blocks, or to gate the swap on a workload-type signal that the application computes anyway. Our router already labels requests, so we gate on its label. The Python below is our own code, and the arguments hold the prompt texts:

```python
def advisor_prompt(workload_type, haiku_block, timing_block, advice_block):
    if workload_type == "coding":
        return haiku_block
    return timing_block + "\n\n" + advice_block
```

**What stays the same.** Only the system prompt text varies. In both branches the executor calls the advisor without parameters, and the advisor receives the task along with every tool call and result automatically, so neither prompt has to describe arguments to pass.